After an afternoon planning a feature in Claude Code, Hana needs a write-up that her product colleagues can read and edit, plus a visual mockup. She has been copying text into separate tools.

The artifact templates on her claude.ai account also work from Claude Code. Artifacts are what Claude Code publishes to claude.ai, on Pro, Max, Ultra, Team, and Enterprise plans. The Claude Docs template suits a document that other people will read and edit, and the Claude Design template suits a visual design. An account can include others, such as Sheets, Whiteboards, or Data.

To see which ones her session has, Hana asks Claude to list the artifact templates available to her. On Team and Enterprise plans the template must be turned on for the organization, and Enterprise custom roles must include it. The Docs and Sheets templates also need the Claude Docs connector.